The "Framework Integrations" reference is a file in the Zoom plugin, a partner-built Claude plugin kept in Anthropic's knowledge-work-plugins GitHub repository. It belongs to the plugin's video-sdk skill and sits at `partner-built/zoom-plugin/skills/video-sdk/web/examples/framework-integrations.md`. The file describes itself as "Official quickstarts and patterns for popular frameworks." For the web version of the Zoom Video SDK it links Zoom's quickstart repositories and shows sample code, including Next.js with the App Router, Next.js with the Pages Router, and Vue 3 / Nuxt 3.